**What takes the place of a hand-written agent loop?**

An existing loop, whether custom code on the Messages API or the Claude Agent SDK's, gives way to a session plus an event stream on Claude Managed Agents (beta). Two things must exist beforehand: an environment supplying the required runtimes and networking, and an agent definition holding the ported system prompt and tools. Over HTTP, `POST /v1/sessions` starts the session and `GET /v1/sessions/{session_id}/events/stream` delivers its events. The Python SDK names these calls `client.beta.sessions.create()` and `client.beta.sessions.events.stream()`; Ruby names the streaming call `client.beta.sessions.events.stream_events()`.